**Does Anthropic provide any ready-made Cowork plugins, or do I start from nothing?**

There is a starter set. When Anthropic added plugin support to Cowork, it open-sourced 11 plugins that its own team had built and was using. The full list is Productivity, Enterprise search, Plugin Create/Customize, Sales, Finance, Data, Legal, Marketing, Customer support, Product management, and Biology research. Anthropic offered them as a way to get started: users can begin with this open-source collection, customize the plugins, or build something entirely new.